**Q: I'm wiring up the worker side of a self-hosted sandbox for Claude Managed Agents. Which identifiers and commands should I be searching for?**

For code, four names belong to self-hosted sandboxes in Claude Managed Agents:

- `EnvironmentWorker.run`
- `EnvironmentWorker.handle_item`
- `environments.work.poller(drain)`
- `beta_agent_toolset`

On the command line, Anthropic's `ant` CLI has two related commands:

```
ant beta:worker poll
ant beta:worker run
```

Self-hosted sandboxes also cover webhook-driven wake, which is worth reading about next to the polling names. All of this applies to the self-hosted configuration, `config:{type:self_hosted}`. Take the exact signatures and command options from the self-hosted sandboxes page at `https://platform.claude.com/docs/en/managed-agents/self-hosted-sandboxes.md` before you write the worker.